**A colleague says prompt chaining is obsolete now that Claude plans and delegates by itself. True, or should we keep our four-stage pipeline?**

Partly true. Anthropic's prompting guidance for current Claude models (it covers Claude 4.6 and later models and Claude Haiku 4.5) says that adaptive thinking and subagent orchestration, where Claude hands work to specialized subagents, let Claude do most multistep reasoning internally. A chain built only to walk the model through steps may no longer be needed.

Explicit prompt chaining, meaning one task broken into sequential Claude API calls, still earns its place in two cases: you need to inspect what each stage produces, or you must enforce a specific pipeline structure. If either describes your four stages, keep them.